# From an Empty PHP File to a Nested Playlist Schema in Four Steps

These steps build a structured outputs model with the Claude PHP SDK. Structured outputs is a stable Claude API feature, available for models including `claude-opus-5-6`, that returns JSON matching a schema, and the SDK derives the schema from your classes.

**1. Import three names from three namespaces.** The attribute sits under `Attributes`, the trait under `Concerns`, and the interface that your classes implement under `Contracts`.

```php
use Anthropic\Lib\Attributes\Constrained;
use Anthropic\Lib\Concerns\StructuredOutputModelTrait;
use Anthropic\Lib\Contracts\StructuredOutputModel;
```

**2. Define the list element as a model of its own.** It implements `StructuredOutputModel` and uses the trait.

```php
class Track implements StructuredOutputModel { use StructuredOutputModelTrait; public string $title; }
```

**3. Write the outer class in the same pattern.** Each `#[Constrained]` attribute stands immediately before the typed public property that it governs.

```php
class Playlist implements StructuredOutputModel
{
    use StructuredOutputModelTrait;

    #[Constrained(format: 'email')]
    public string $curatorEmail;

    #[Constrained(itemClass: Track::class, minItems: 1)]
    public array $tracks;
}
```

The `itemClass` argument tells the SDK that `$tracks` contains `Track` objects, which gives the array an `items` schema. Arrays of scalars such as `string[]` get an unconstrained `{"type":"array"}` instead.

**4. Confirm what the API will enforce.** Five arguments go out in the schema: `description`, `format`, `const`, `itemClass` and `minItems`. All three arguments used in `Playlist` belong to that group. The limit to remember concerns `minItems`, for which only 0 and 1 are allowed values. The playlist can therefore demand at least one track through `minItems`, but not at least ten.